**Knowing who invoked a browser tool call**

A browser tool call in the Claude Platform's beta Messages API can come from two parties. The model may invoke the tool itself, or a server tool may invoke it on the model's behalf. Tool use blocks for the browser toolset, including `BetaBrowserScreenshotToolUseBlock` and `BetaBrowserReadPageToolUseBlock`, can record which of the two it was. That information is optional, has the type `BetaToolUseCaller`, and lives in the field named `caller`.